**`UserPromptExpansion` input for a plugin skill (Claude Code)**

The `UserPromptExpansion` hook in Claude Code runs when a user-typed command expands into a prompt. For a plugin skill typed as `/my-plugin:example-skill arg1 arg2`, its JSON input includes the values below alongside the common input fields. The command name carries the plugin prefix without the leading slash, the arguments arrive as one string, and the source is `plugin`.

```json
{
  "expansion_type": "slash_command",
  "command_name": "my-plugin:example-skill",
  "command_args": "arg1 arg2",
  "command_source": "plugin",
  "prompt": "/my-plugin:example-skill arg1 arg2"
}
```